Trailing blank rows in an XLSX contacts file are dropped when it is parsed for import into TRES Finance: a row is skipped if every value in it is `None` or empty. The filter is there because openpyxl, the Python library used to read the workbook, picks up empty rows at the bottom of the sheet. This observation and the skip rule are part of the `tres-import-contacts` skill in the TRES Finance plugin for Claude Code.